The tunnel token and the server certificate are the two credentials that a tunnel stack (the proxy and cloudflared containers) needs at runtime in MCP tunnels on Claude Platform, a research preview feature. The tunnel token authenticates cloudflared's outbound connection. The server certificate is signed by a CA registered on the tunnel, and the proxy presents it during the inner TLS handshake with Anthropic's back end. You can supply both through programmatic access or manually.